**Running the desktop app against a provider of your choice**

A company may want Claude Desktop's inference billed by a provider it picks, under its agreement with that provider. The options are Amazon Bedrock, Microsoft Foundry, Google Cloud's Agent Platform, a compatible gateway, the Anthropic API itself, Claude Platform on AWS, and Claude Models on Google Cloud (Anthropic managed). For those last two, the cloud vendor does the billing, but the conversations fall under Anthropic's Commercial Terms of Service. The setup that sends inference to a customer-configured provider is called Claude Desktop on third-party (3P) mode, or Claude Desktop on 3P.